**Q: Our operating partners are stretched thin across a dozen companies, and everyone wants help with AI. Can the Private Equity plugin for Claude help us work out where they should spend their time?**

That is the job of its `ai-readiness` skill. According to the Private Equity plugin's listing in the Claude marketplace, the skill scans the portfolio for the highest-leverage AI opportunities and ranks where to deploy operating-partner time. Its inputs are quarterly updates and financials, which it ingests across multiple portfolio companies rather than one business at a time. For a fund in your position, the result is a ranking that indicates where an operating partner's hours should go. The plugin also has an `/ai-readiness` slash command, described as "Scan the portfolio for the highest-leverage AI opportunities."